A brewery already hosts a remote tool server that reports on tanks and fermentation batches. Its Java shift assistant relays each call between Claude and that server with custom glue code, which the developer hopes to delete.

The MCP connector, a beta feature, attaches an MCP server to the request. Its types in the Claude API Java SDK are `BetaRequestMcpServerUrlDefinition` and `BetaMcpToolset`, both found in `com.anthropic.models.beta.messages`.

```java
import com.anthropic.models.beta.messages.BetaRequestMcpServerUrlDefinition;
import com.anthropic.models.beta.messages.BetaMcpToolset;
import com.anthropic.models.beta.messages.MessageCreateParams;
```

Their package fixes the rest of the call. The assistant sends the request through `client.beta().messages()` and builds it with the beta `MessageCreateParams`, not the class of the same name in `com.anthropic.models.messages`. Two builder calls are used together: `.addMcpServer(...)` and `.addTool(BetaMcpToolset.builder().mcpServerName(...).build())`.